**How do I break spend down by the tags people put on their chats and sessions, as opposed to project tags?**

Two steps are needed in the Usage and Cost Analytics API (beta header `analytics-usage-cost-2026-08-24`). In the request, group by `tags.claude_apps[<key>]`, with your tag key in place of `<key>`. In the response, read each row's value from `claude_apps`, using the tag key spelled as it's stored.

If every row comes back without a value, recheck both steps: the grouping in the request and the key spelling in your code. Then confirm that the tag is allowed on chats and sessions. Having some rows with a `null` value is a different matter, because those rows are expected even for a required tag.